A school office clerk has two jobs for Claude: making a one-page lunch order sheet fillable, and building an enrollment packet with an unusual layout. He isn't sure whether both call for the same settings.

For creating or converting interactive PDF forms in Claude, the starting point is the default model. From there he adjusts the effort level, which is changed in the model menu next to the send button. A simple form like the lunch sheet suits a lower effort level, which brings faster answers. Complex layouts or unique design elements, as in the enrollment packet, call for raising it. So he lowers the effort for the first task and raises it for the second.